After rolling out a command-checking script to every workstation, Kwame, a platform engineer at a logistics company, finds that it doesn't fire when developers work in Code sessions of Claude Desktop on 3P (third-party). The file on each device looks correct.

The script is a hook, something that runs at a set point in a session, and Kwame wrote it under the `hooks` key of the device's Claude Code managed settings. His company's Code sessions, however, also get settings from another place. When Code sessions receive server-managed settings, or the `code` settings of a Claude apps gateway, they follow those settings by default.

Kwame needs to add the same hooks to whichever of those two sources his Code sessions get, in addition to the managed settings on each device.